`change.patch` and the snapshot pairs feed two separate diff views in the claude-api skill's eval report, and both live in a non-baseline variant directory such as `v1`. `change.patch` is a unified diff of the harness files that were edited, cut against the user's real source paths, and the diff view in the Harness Changes panel depends on it. The pairs `<name>.before.<ext>` + `<name>.<ext>` hold each edited file before and after the edit, and the cumulative vs-baseline diff depends on them. A missing input removes its view without any error.